**Q: Can I assume every effort setting on a higher Claude tier costs more than every setting on the tier beneath it?**

No. Cost ordering is dependable inside a tier but not between tiers. Picture the model × effort grid used in a Claude API cost search, with one row per model tier and effort rising from low to high across the columns. Within a row, cost rises with effort; that held in every row of both measured programs. Across rows, the measured cost bands can overlap, so a cell in a stronger tier's row may cost less than a cell in a weaker tier's row. Measure cross-tier costs on your own eval instead of ranking tiers by assumption.